**Our last plugin release worked, but the new one keeps returning `registration_pending`. When do I give up, and can I roll back?**

Once a repeated Plugins API upload also returns `registration_pending`, let that response's `x-should-retry` header decide. With `true`, the server treats the failure as temporary: wait the time in `retry-after` and upload the same files again. Every upload stores one more version, so set your own cap. With `false`, stop and contact support with the `request_id`.

After stopping, you can roll back. Set `served_version_id` to the earlier version that worked, and the server registers its skills again. Doing so pins the plugin, and the pin cannot be undone.